A developer generating long technical manuals raises `max_tokens` to a large value, so that Claude has room to think and write a full chapter. The call now fails in the Claude SDK, which refuses the request. The code has no use for live output, so it was written to wait for one complete response.

The SDK can refuse a non-streaming request that could run longer than 10 minutes, and a large `max_tokens` value can trigger that. The threshold is set per SDK, so a value accepted in one language may not carry over to another.

The fix is to stream the request and collect the final message with the SDK's helper. The manual generator keeps its large limit, and the code that saves the chapter works from the finished message that the helper assembles.